For every channel in a workspace, Slack is the place to look, since Slack holds that full list. The Claude API answers a narrower question: which channels of a single Slack workspace have been set up for Claude Tag. Those come back sorted by `created_at` with the newest at the top, and any channel lacking setup is left out. The beta operation is List Slack Channels, sent as GET `/v1/organizations/claude_tag/slack_channels`.